Jason Clinton's July 21, 2026 article on securing Anthropic's software development lifecycle (SDLC) lists four overarching strategies that Anthropic deployed. They are: shifting security left and fully integrating it with the code development stage; using hard access and identity boundaries to contain the blast radius; combining automated deterministic and agentic reviews before and after production; and inserting humans in the loop at the highest-leverage points. Clinton, Anthropic's Deputy CISO, says the aim was to secure the lifecycle without significantly throttling development velocity.